A data engineer, Aiko, is drawing a history chart of the documents in her company's Claude Security projects. A rollback event gives her two version IDs, and she needs to know which way to point the arrow between them.

The event is `claude_security_knowledge_document_version_restored` in the Claude Compliance API activity feed (`GET /v1/compliance/activities`). It records an earlier version of a scan project's knowledge document being written back as the newest version. Abridged, it looks like this:

```json
{
  "type": "claude_security_knowledge_document_version_restored",
  "restored_from_memory_version_id": "memver_...",
  "memory_version_id": "memver_..."
}
```

`restored_from_memory_version_id` is the earlier version whose text was written back. `memory_version_id` is the new version that the restore produced, so Aiko's arrow runs from the first to the second. `memory_version_id` is optional and is absent in the rare case that no version identifier is available, which leaves her chart with only the starting point.